If **Reset usage limits** is unavailable on the Users page in Claude for Government, one cause is a setting that an organization owner can view but not change. The same setting governs whether owners can build and edit their own seat tiers on the Tiers page alongside the tiers that Anthropic manages. A tenant administrator controls it, it starts on, and its name on the **Config** page is **Let organizations manage their own seat tiers**.